**Q: I'd like my Claude Agent SDK agent to work on its own for long stretches, but letting it run any shell command or network request unchecked makes me nervous. Is there a mode where something reviews those actions for me?**

Look at the `"auto"` permission mode. It uses a model classifier to review actions such as shell commands and network requests, and the classifier allows or blocks each action it reviews. The mode suits autonomous agents that still want safety guardrails on tool use.

Select it by setting `permission_mode` in Python or `permissionMode` in TypeScript to `"auto"`, and check auto mode's availability for your setup first. It differs from `"default"`, where calls needing approval go to your own `canUseTool` callback, and from `"bypassPermissions"`, which runs tool calls without asking.